**Q: Our latency and token spend both jumped after we moved a document-analysis service on Claude Fable 5.2 from `medium` to `high`. Did we make a mistake?**

Not necessarily, since that jump is the expected trade. Effort sets how much Claude Fable 5.2 thinks and how many tokens it spends. Going from `medium` to `high` raised scores on most of the coding and knowledge-work evaluations that Anthropic tracks, but the step uses more tokens, and turns take noticeably longer to finish.

Your own evals decide whether the gain matters for this service. Run them at both levels. For any task where results hold at `medium`, move back down to `medium`, and keep `high` for the tasks where quality drops without it.